Multi-image input is part of Claude vision: a single Claude API request may hold several `image` content blocks, and the model analyzes them jointly. With a vision model such as Claude Opus 5.6 (`claude-opus-5-6`), this serves three kinds of work. A developer can compare images, ask what differs between them, or pass in a sequence, such as the pages of a document. A question like "How are these images different?" can follow two images in the same `user` message and be answered from both.